**Questions about a recently released developer tool**

When someone asks about a developer tool or an AI model, the facts may have changed within months, so the name itself needs checking before any answer is given. The same is true of a name that the model can't confidently place. The desired behavior from Claude Fable 5.1, which tends to answer from memory at `low` effort, is a search first, with at least one query keeping the name just as the user wrote it and other queries free to rephrase. Anthropic's search nudge, placed in the system prompt, requests this.